An edit that Claude makes in the terminal to a skill that came from claude.ai is not saved to the user's claude.ai account at that point. The user learns this from Claude Code itself, which reports that the change isn't saved and explains how to save it. This behavior is part of the sync that brings skills and plugins enabled on claude.ai into Claude Code terminal sessions signed in with the same account.